"Startup Builds: Getting Started with Loops," Anthropic's on-demand webinar on loops in Claude Code, includes instruction on fixing a loop that won't stop. The webinar also tells attendees that they will leave with runnable loop recipes, which they can rerun on their own codebase the next day. Its speaker is Mark Nowicki of Anthropic's Applied AI team.